Two Claude API mechanisms can deliver a new operator instruction, and prompt caching treats them differently. An edit to the top-level `system` field changes the prompt ahead of the whole conversation history. Caching is a prefix match, so every cached turn is then re-processed uncached. A mid-conversation system message, `{"role": "system", "content": "..."}` appended to `messages[]`, comes after the history and leaves the cached prefix intact. The appended form needs a supporting model and platform: Claude Opus 5.5 and Claude Haiku 5.5 are among the models that accept it, and Claude Sonnet 5 does not.